**Summarizing customer feedback with Claude in Python: how do I make the call fast and print only the text?**

Use Claude Haiku 5.5 at low effort, then search the response's content for the block whose type is `"text"`:

```python
import anthropic

client = anthropic.Anthropic()

message = client.messages.create(
    model="claude-haiku-5-5",
    max_tokens=1024,
    output_config={"effort": "low"},
    messages=[
        {
            "role": "user",
            "content": "Summarize this customer feedback in 2 sentences: [feedback text]",
        }
    ],
)
print(next(block.text for block in message.content if block.type == "text"))
```

Effort is this model's main speed and cost control, and `low` is its cheapest, fastest level. Setting `max_tokens` to 1024 leaves space for thinking. In the last line, the Python SDK's `message.content` is scanned block by block, and the text of the first block typed `"text"` gets printed, so the code selects by type and not by position.